On-call staff at a parcel-locker company carry a recurring chore. Their support-reply service authenticates to the Claude API with SPIRE tokens, SPIRE's key endpoint is private, and someone must export new signing keys after every rotation. The team wants automation without making the endpoint public.

A SPIRE Server BundlePublisher plugin covers the export. The choices are `aws_s3`, `gcp_cloudstorage` and `k8s_configmap`, configured with `format = "jwks"`. At every rotation, the plugin pushes the JWT signing keys to that external storage.

Publishing is only half of the pipeline. The Workload Identity Federation issuer registered with `"jwks": {"type": "inline", "keys": [...]}` still has to receive the keys, so a second step updates its inline keys through Anthropic's Admin API. That step should also drop superseded keys after their tokens expire, since leftover inline keys stay trusted indefinitely.